What a per-case wall-clock ceiling does in a Claude eval runner is narrower than it may seem. This hard limit on a case's total time has two effects when it fires: the slot that the case occupied is reclaimed, and no further retries are made. Aborting the underlying request is beyond its reach, so the call that timed out may keep running in the background after the runner has moved on.